`/model` run inside a Claude Code background session you have attached to, meaning you entered its full conversation from agent view (research preview), switches that session's model. It also has a side effect: picking from the model picker or typing `/model <name>` saves the choice as your default for new sessions. Pressing `s` in the picker avoids that by making the switch session-only. A session-only switch persists if the session is respawned.